"Say what the account is used for" is step 5 of linking a cloud account in Anthropic's Verification Portal. It falls after you grant verification access in your cloud and before you click **Verify**. The portal can present the question for an AWS account or a Google Cloud project, and it offers two answers: **Internal use** and **Customer use**. Whichever you give, you can't revise it yourself afterward. A change needs Anthropic support.